A construction-estimating startup deployed its first safety-data bucket with a CloudFormation stack months ago. A new blueprint-summarizing product needs another bucket, and the developer sees two options: open a fresh AWS account, or squeeze the new bucket into the existing stack.

Neither is the route for Enterprise Frontier Safeguards (EFS), the beta program that writes Sealed Safety Data (encrypted prompts, responses and model reasoning) to storage the customer owns. More than one bucket can be connected from the same AWS account. The condition is that every bucket has its own CloudFormation stack or its own Terraform folder. The startup leaves the first stack alone and launches a second one for the new bucket, or, if it prefers Terraform, uses a separate folder. On Claude Platform and Claude Platform on AWS, the workspace's bucket is then selected in the Claude Console.